**A populated config ends the need for setup**

An already populated plugin config means no fresh setup interview is needed in Anthropic's claude-for-legal ip-legal plugin. Claude is directed to look at that config, the `CLAUDE.md` practice profile holding the user's IP positions, before asking anything, and to stop if it has been filled in. Repeating the interview each session is counted as a failure mode by the skill that conducts it, cold-start-interview, although a user can still request a re-run with `--redo`.